**Mocking the Admin API for unit tests. I guessed that List Project Tag Keys returns a bare array of names. Close?**

Not quite. For Claude Enterprise project tags (beta), the response is an object with a `data` array and a top-level `next_page` field. Each entry in `data` is a full object for one tag key, the category that projects are tagged under. A fixture with one tag key looks like this:

```json
{
  "data": [
    {
      "type": "project_tag_key",
      "id": "tkey_011CBw5RtN2mKq8sHbYx3LdZ",
      "key": "team",
      "allow_any_value": true,
      "created_at": "2026-11-12T16:40:09Z",
      "archived_at": null
    }
  ],
  "next_page": null
}
```

The name that you expected is in `key`, next to `type`, `id`, `allow_any_value`, `created_at` and `archived_at`.